Anthropic-schema client tools, such as the bash, text editor, memory and computer use tools, can't be called asynchronously on the Claude Messages API. Async tools let an application reply to a slow call with a `"running"` result and send the final one later, but only for custom tools that the request defines. An agent that runs slow commands through something like the bash tool should get a custom tool for those commands, and calls to that custom tool can be async.